Complete details on an Investigational Device Exemption (IDE) submission are in 21 CFR Part 812: Investigational Device Exemptions, while those for an Investigational New Drug (IND) submission are in 21 CFR Part 312: Investigational New Drug Application. CFR stands for Code of Federal Regulations. Both pointers come with a warning that a protocol template supplies only one piece of what such a submission requires. They appear in `FDA-Clinical-Protocol-Template.md`, part of the clinical-trial-protocol skill in Anthropic's anthropics/healthcare repository.